Controlling access in Claude Security, a beta on Enterprise plans, happens at two levels. When an admin needs to determine who may create projects, or who may view, triage, or manage every project, the tool for that is role-based access control, or RBAC. When the goal is to give someone access to one particular project, that project is shared with one of three roles: Full, Triage, or View.